**Q: Attaching a customer's encryption key for EFS gives `key_profile_mismatch`. How do I recover?**

This error can appear when a platform offering Enterprise Frontier Safeguards (EFS) on Claude Platform attaches a customer's key. Inspect the user profile ID on the external key. The field is `user_profile_id`, with these SDK spellings:

| SDK | Field |
| --- | --- |
| Java | `userProfileId` |
| PHP | `userProfileID` |
| C# and Go | `UserProfileID` |

If the value is wrong or missing, and no workspace uses the key, you can delete the external key and then add the customer's key again. Both conditions have to hold, so confirm that the key is unused by any workspace before you delete it.